**Three Views of Etsy Orders: orders-to-ship, packing-list and month-summary Compared**

The Order Management for Etsy plugin in the Claude marketplace has three skills (named tasks used in chat) that turn order data into something a seller reads. They differ in what they cover, how they arrange it and when the plugin's listing says to use them.

| | orders-to-ship | packing-list | month-summary |
|---|---|---|---|
| Result | Open orders that still need to be shipped | A packing list or a production list | A summary of one month's orders |
| Arrangement | Most urgent first | Grouped by order or by product | Summed up for the month |
| Details shown | Ship-by dates, personalization | Options, quantities, exact personalization | Number of orders, items, order value, top products, options, countries |
| Typical request | What to ship today; which orders are late, open or pending | A pick list; packing slip text | An order report; what sold best; comparing two months |

Timing is the concern of orders-to-ship, the only one of the three whose description mentions ship-by dates and ranking by urgency. A seller who needs to make or pack goods turns to packing-list, which offers a choice between grouping by order and grouping by product. Questions about how a month went, such as which products led or which countries appeared in the orders, go to month-summary.

Some details overlap. Personalization appears in both orders-to-ship and packing-list, where it is described as exact, while options appear in both packing-list and month-summary.